**Does Claude Docs have its own allowance, or does it eat into my normal Claude usage?**

Claude Docs counts toward your plan's usage limits, the same as the rest of your work with Claude. How much a request uses depends on its size. Asking Claude to draft a long doc from several sources, say your notes plus a deck in a connected app, consumes more of your limit than a typical message does. Expect a heavy drafting request like that to leave you less room for other work with Claude.